**Comparing a workspace's limits with the organization's**

*I want to print our org-wide rate limits next to those of one team's workspace. Python. Is that one request or two?*

It takes two calls to the Anthropic Admin API. The organization call is backed by `GET /v1/organizations/rate_limits` and accepts `model` and `group_type`; the workspace call takes the workspace's ID.

```python
org = client.beta.organization.rate_limits.list(model=..., group_type=...)  # fill in both values
ws = client.beta.organization.workspaces.rate_limits.list(workspace_id)
```

Both lists support pagination, so don't assume one response holds everything; the Python iterator fetches further pages automatically. On API version `2026-10-21`, the responses drop the `group_type` field without any error, and you read `group.type` instead. The `group_type` query parameter is unchanged.